Fatima is a recruiter who does her work in Chrome. She has started a task in Claude on the web and wants it to carry on in the browser she already has open. While reading candidate pages, she also keeps copying paragraphs into another tab to ask about them.

The Claude in Chrome browser extension covers both needs. With it, a task in Claude can work in her own Chrome, whether that task was started on the web or in the Claude desktop app. The same extension also opens Claude in Chrome next to the page she is on, so she can ask her question beside the page.

This differs from the desktop app's built-in browser, a panel inside the app with its own tabs and history. The built-in browser leaves Chrome free for her, while the extension works in Chrome itself.